Judging whether Claude answered well means looking at the answer alongside what was asked. For a test input like "How do I make oatmeal?", both the question and the cooking instructions Claude returned are examined, and the pair is assessed for quality. In a prompt evaluation workflow, the part that performs this assessment is called the grader, and passing question and answer pairs through it is the fourth of the five steps.